Converting an image to another format, saving it again, or taking a screenshot of it can strip the metadata that came with the file. For files generated by Claude, that metadata is where the provenance mark lives: the Content Credential, a signed label built on the C2PA open standard. If the free Claude Content Checker finds no Claude-issued credential on such a copy, the file may still have come from Claude, since these steps and other means can remove the label.